A platform engineer reviewing what his team may install wants to know which tools the plugin-building command can use and whether it needs input to start. He opens `plugins/plugin-dev/commands/create-plugin.md`, the file behind `/plugin-dev:create-plugin` in the anthropics/claude-plugins-official repository.

The frontmatter answers both questions:

```
argument-hint: Optional plugin description
allowed-tools:
  [
    "Read",
    "Write",
    "Grep",
    "Glob",
    "Bash",
    "TodoWrite",
    "AskUserQuestion",
    "Skill",
    "Task",
  ]
```

The argument, a description of the plugin to build, is optional. Whatever the user types after the command reaches the prompt through `$ARGUMENTS`, on the line labelled "Initial request". The nine permitted tools are Read, Write, Grep, Glob, Bash, TodoWrite, AskUserQuestion, Skill and Task, so the engineer can see that the list includes both file writing and shell access.